**Spell checking across all your Claude Code projects**

To have misspelled words underlined in the Claude Code prompt input whichever project you're in, configure the feature at the user level, with aspell, hunspell, or ispell installed on your `PATH`. Undoing it happens in the same spot, either by removing the entry or by setting `enabled` to `false`. The file is `~/.claude/settings.json`, and the entry is the `spellcheck` setting:

```json
{
  "spellcheck": { "enabled": true }
}
```